**Shortening a retention period deletes older data at once**

If a Claude Enterprise organization moves from a 90-day period to a 30-day period, chats and projects that fall outside the 30 days are gone as soon as the change is saved. The removal does not wait for a later scheduled day, and nothing deleted can be brought back. This immediate effect applies whenever an Owner or Primary Owner saves modified custom data retention settings.